**Refactoring log: deleting the manual loop from a Python Claude agent**

Before the change, the calendar agent drove Claude API tool use by hand. It tested whether `response.stop_reason` equaled `"tool_use"`, ran every tool that Claude requested, added the assistant content and the tool results to `messages`, called the API again, and repeated. An `except` branch turned each tool failure into a `tool_result` block containing the error text and `is_error: true`. That branch kept the process alive and left Claude able to correct its input and retry, ask the user a clarifying question, or describe the limitation.

Anthropic's "Build a tool-using agent" tutorial follows the same route: one hardcoded call, then an agent with several tools, parallel calls and error handling, then a final version that folds everything into the tool runner. The tool runner is the SDK's beta abstraction over the loop.

After the change:

```python
import json

import anthropic
from anthropic import beta_tool

client = anthropic.Anthropic()


@beta_tool
def list_calendar_events(date: str) -> str:
    """List all calendar events on a given date.

    Args:
        date: Date in YYYY-MM-DD format.
    """
    return json.dumps(
        {"events": [{"title": "Existing meeting", "start": "14:00", "end": "15:00"}]}
    )


final_message = client.beta.messages.tool_runner(
    model="claude-opus-5-6",
    max_tokens=1024,
    tools=[list_calendar_events],
    messages=[{"role": "user", "content": "What is on my calendar for March 30, 2026?"}],
).until_done()

for block in final_message.content:
    if block.type == "text":
        print(block.text)
```

Removed code:

- The `while` loop and the `messages.append` calls, since the runner manages the conversation.
- The dictionaries that built `tool_result` blocks, since the runner formats results.
- The `try`/`except` branch, since the runner wraps errors internally and a tool function may simply raise.
- The hand-written `input_schema`, since `@beta_tool` derives the schema from the function's signature.